**What an MCP server sends back after listing prompts successfully**

When a client asks a Model Context Protocol (MCP) server for its prompts with `prompts/list` and the request succeeds, the reply is a JSON-RPC envelope with three members. The version marker is `jsonrpc: "2.0"`, the identifier `id` has the type `RequestId`, and the payload under `result` has the type `ListPromptsResult`. Version 2026-07-28 of the MCP specification names this success envelope `ListPromptsResultResponse`.

```json
{
  "jsonrpc": "2.0",
  "id": "list-prompts-example",
  "result": {
    "resultType": "complete",
    "prompts": [{ "name": "code_review" }],
    "ttlMs": 600000,
    "cacheScope": "public"
  }
}
```